**Q: My leadership keeps asking for an ROI number on our AI rollout. How does Thomson Reuters' CTO think about this?**

Joel Hron takes what Anthropic's July 8, 2026 article calls a contrarian view of AI's return on investment. "If you try to optimize too much for the rate of return calculation, you miss the forest for the trees," he said. He wants teams to feel the cultural and mindset shift first, and only then tune for cost per task. Measurement has not gone away at Thomson Reuters, though. Hron still tracks traditional engineering measures such as DevOps Research and Assessment (DORA) and the time from idea to production.